**`group_settings` in the Claude Desktop configuration document**

`group_settings` is the part of the Admin API's `desktop_config` document that holds per-group permission policies for a Claude Desktop deployment. It is an object with an `entries` list, ordered by rank with the highest first. Each entry has a `group_id` and that group's `config`. The API accepts a `group_id` that matches no group; such an entry applies to nobody until a group with that ID exists.